**`healthy` in `anthropic_beta_external_storage`**

`healthy` is a read-only Boolean in the Anthropic Terraform provider's `anthropic_beta_external_storage` data source, which describes a bucket in an organization's own cloud account that Anthropic writes inference data to. The attribute reports whether the bucket passed its latest recorded check. Anthropic's documentation attaches a warning: "It can stay `true` after the bucket stops working, so don't use it for monitoring." The attribute has this meaning and this warning in all three places where it appears:

```
status.active.healthy
status.available.healthy
status.draining.healthy
```